**Export row and diagnosis row compared**

The downtime log of `daily-production-report`, a skill in the claude-for-manufacturing plugin, holds rows from two kinds of origin. Some come from the MES (manufacturing execution system) or historian export, which the skill already reads. Others come from the `breakdown-diagnosis` skill under the downtime record contract, version 3.

| Aspect | Export row | Record from a diagnosis |
|---|---|---|
| Place in the report | A row in the downtime log | A row in that same log, not a separate feed |
| Stoppage fields | The export's shape | Identical to an export row |
| `source_system` | `mes_export` or `historian_export` | `breakdown_diagnosis` |
| Diagnosis fields | Not part of the export's shape | Added on top, additive only |

The match in the stoppage fields is intentional. The contract defines the record as the MES downtime export's shape plus diagnosis fields and says it is deliberately not a richer object. If the shapes differed, the report would have to reconcile two sources of downtime, and the contract identifies that step as the way a stoppage gets counted twice or dropped.

Several of the added fields are optional:

- `diagnosis_ref` points to the ranked diagnosis that the record came from.
- `leading_cause` gives the top-ranked candidate as text.
- `leading_cause_confidence` is an enum of `high`, `medium` or `low`, and is never a bare percentage.
- `cited_work_orders` lists the maintenance work orders that support the leading cause.
- `pm_adjustment_proposed` is a boolean that says whether a PM (preventive maintenance) plan change was drafted.